**`error_code` on a `409` from a plugin update**

`error_code` separates a passing conflict from a naming clash on `POST /v1/organizations/plugins/{plugin_id}`, the served-version change in the Claude Enterprise Plugins API. When a `409` carries no `error_code`, an upload to the plugin or another served-version change has not finished yet, and a retry shortly afterward is the remedy. When it is `skill_name_taken`, the plugin sits in the library marketplace and an organization skill now holds the name of a skill in the requested version. Choose another version, upload one with the skill renamed, or remove the organization skill in claude.ai.